Tomás, a finance analyst, sees many decisions twice. His team agrees on something in a chat channel, and someone then confirms it by email. He worries that a summary drawn from both tools will repeat itself and make one decision look like two.

The digest skill of the Enterprise Search plugin, found in Anthropic's anthropics/knowledge-work-plugins repository on GitHub, addresses this directly. The skill has Claude gather recent activity from every connected source and turn it into a digest, a structured summary of what matters. Among its instructions is to deduplicate cross-source activity: when the same decision shows up in both chat and email, it becomes one entry.

For Tomás, a budget approval that was reached in a thread and repeated in his inbox should appear a single time under the digest's decisions, which the template formats like this:

```
- [Decision 1] — [context] ([source], [date])
```